**Q: My users phrase things vaguely. Can I make Claude lean toward doing the work without having to be told each time?**

Yes. For current Claude models, including Claude 4.6 and later models and Claude Haiku 4.5, add a block like this to the system prompt:

```text
<default_to_action>
By default, implement changes rather than only suggesting them. If the user's intent is
unclear, infer the most useful likely action and proceed, using tools to discover any
missing details instead of guessing. Try to infer the user's intent about whether a tool
call (e.g., file edit or read) is intended or not, and act accordingly.
</default_to_action>
```

The block makes implementation the default. It directs Claude to pick the likeliest useful action on an unclear request, look up missing details with tools, and judge whether the user wants a tool call such as reading or editing a file.